Two route-planning add-ons for Claude at a moving company have been merged into one. The developer's cleanup script tries to remove the leftover and cannot, even though the Enterprise Admin API key carries `write:plugins`.

The key is not the cause. In Claude Enterprise, add-ons are plugins, each held in a marketplace, and every marketplace has a source. A source of `github`, `gitlab` or `public_git` means that the plugins are synchronized from a Git repository that the marketplace's owner connected. The Plugins API cannot delete plugins there, and nothing can be uploaded there, because the next synchronization would undo either change.

To confirm, take the plugin's `marketplace_id` and look the marketplace up with `GET /v1/organizations/plugin_marketplaces/{marketplace_id}`. If it is synchronized from Git, remove the leftover plugin from the connected repository. Edits to the merged plugin belong in that repository too.